A developer building an internal dashboard for a logistics company lists Claude Managed Agents sessions and sees only some of them. Her first idea is to compute page numbers herself, the way her own database tables work.

Most list endpoints of Claude Managed Agents (beta, header `anthropic-beta: managed-agents-2026-04-01`) paginate with cursors instead. A cursor is an opaque value that the API hands out and the client passes back. Two query parameters control a request: `limit` sets the maximum number of items per page, and `page` carries a cursor from a previous response, either a `next_page` or a `prev_page` value. The response returns `next_page`.

```
GET /v1/sessions?limit=20
GET /v1/sessions?limit=20&page=<next_page from the first response>
```

Her dashboard stores the `next_page` value of each response and sends it as `page` on the following request.